**Q: To get rid of the popping in the ElevenLabs <> Claude voice assistant, can't I just stay on the free tier and switch the audio format?**

Not on the free tier, where MP3 is required. The ElevenLabs <> Claude cookbook in Anthropic's claude-cookbooks repository calls the popping expected behavior when MP3 is used on the ElevenLabs free tier. Eliminating it entirely takes two changes: upgrade to a paid ElevenLabs tier, and modify the script to use the `pcm_44100` format instead of MP3. The cookbook's reason is that the PCM audio format provides cleaner streaming without the decoding issues that incomplete MP3 frames cause.